Before adding anything to her workflow, a computer science lecturer named Dr. Okafor likes to know who made it. She is considering an add-on that would let Claude read the change history of her course repositories, and she wonders whether its makers have built other Git tools.

The add-on is the GitKraken plugin for Claude, and its marketplace listing identifies the builders. It comes from the team behind three other products: GitKraken Desktop, GitLens and the GitKraken CLI. The listing follows those names with the phrase "trusted by over 50 million developers." That figure is the listing's own claim, attached to the team and its tools, and it is not a count of plugin installs.

The plugin itself is powered by the GitKraken MCP server, which gives Claude access to cross-platform Git data such as commits, branches, pull requests and issues.